Asking Anthropic's Support team for a coupon on Claude Max will not lower the price, because Support is unable to grant one-off discounts. The same holds for Pro and Ultra, the other individual Claude plans, none of which has a standard discount. Special offers do appear occasionally as limited-time promotions. A person hoping to catch one can subscribe to Anthropic's newsletter or follow its official social media accounts, since such offers are typically announced through official channels.